**Q: I see `org:billing_attribution` on our Linked billing app's Permissions tab. Can I remove it as a test and put it back if things fail?**

You can't treat it as a reversible test. `org:billing_attribution` is a deprecated scope, and when it's listed on the **Permissions** tab of your OAuth app in the Claude Console, removing it can't be undone. Take care not to confuse it with `billing:attribution`, the scope that lets the app bill your customers. An app gets that one from the **Bill and link to organizations** option, and it should display as turned on under **Billing**. Linked billing, where customers pay for Claude usage through their own Claude organization, is in beta on the Claude API.